Monte Carlo is a plugin listed in the Claude marketplace at claude.com/marketplace/plugins/monte-carlo. The listing describes it in four words, "Data & AI observability", and carries an "Add to Claude" link through which the plugin can be added to Claude. What gets added is the Monte Carlo MCP server, where MCP stands for Model Context Protocol.